**How to add a hosting check for Microsoft Foundry to a TypeScript toolset agent**

Microsoft Foundry comes in two hosting variants, and they list different models for the browser and computer use SDK toolsets. These toolsets are beta classes in the Python and TypeScript SDKs that connect Claude to a browser or desktop through the Messages API. A small lookup in your own code can flag a model that the chosen variant doesn't list.

1. Record the seven models of Foundry hosted on Azure. No supporting platform has a shorter list.
2. Record the models of Foundry hosted on Anthropic. It shares a 14-model list with the Claude API, Claude Models on Google Cloud (Anthropic managed) and Claude Models on Google Cloud (Google managed). That list equals the Azure seven plus seven more.
3. Compare the configured model with the list for its hosting.

```typescript
const hostedOnAzure = [
  "Claude Haiku 5.5",
  "Claude Sonnet 5", "Claude Sonnet 5.5", "Claude Sonnet 5.6",
  "Claude Opus 4.8", "Claude Opus 5", "Claude Opus 5.5"
];

const hostedOnAnthropic = [
  ...hostedOnAzure,
  "Claude Opus 5.6",
  "Claude Fable 5", "Claude Fable 5.1", "Claude Fable 5.2",
  "Claude Mythos 5", "Claude Mythos 5.1", "Claude Mythos 5.2"
];

function isListed(hosting: "azure" | "anthropic", model: string): boolean {
  const list = hosting === "azure" ? hostedOnAzure : hostedOnAnthropic;
  return list.includes(model);
}

console.log(isListed("azure", "Claude Sonnet 5.6")); // true
console.log(isListed("azure", "Claude Opus 5.6")); // false
console.log(isListed("anthropic", "Claude Fable 5.1")); // true
```

The strings are display names used for the comparison, not values to send in a request.

The second array shows when the hosting choice is forced. Claude Opus 5.6, any Claude Fable model and any Claude Mythos model require Foundry hosted on Anthropic, since the Azure-hosted variant lists none of them. A team committed to Foundry hosted on Azure picks from the seven, where the highest-numbered Opus is Claude Opus 5.5 and the highest-numbered Sonnet is Claude Sonnet 5.6.